**Q: Does openshell-policy's circuit breaker trip when a sandbox racks up lots of blocked connections? I figured that's what it counts.**

It doesn't count those. In the openshell-policy reference (anthropics/claude-quickstarts), the breaker lives in `grow`, which decides proposals for more network access, and it calls the same code as `agentpolicy stop`. It stops a session that keeps asking for access it is refused (`max_rejections`, counted since the session was last resumed), or one that asks for something the Claude reviewer calls suspicious, whether rejected or escalated. OpenShell's own drafts are excluded, because a denied connection is not a request and a page the agent fetched could cause any number of them. `grow` also checks for a stop before every decision, so a stop that lands mid-pass is honoured at once.